Someone who wants an AI assistant such as Claude to work with the ADITUS Evo event platform can use the MCP connector made for that purpose, a component that joins AI assistants to the platform. It appears in the Claude marketplace under the name ADITUS Evo, at the address claude.com/marketplace/plugins/aditus-evo, and it can be added to Claude from that page.